Not every row that fails to join is an orphan in the consolidated dataset of the claude-for-manufacturing plugin. A date-window mismatch, such as the contract's example row for WO-88231, carries `mismatch_class` 7 and is explicitly not one. The orphan that a skill must name in its output is an `unmatched` row with `mismatch_class` 1. A different case is a row whose key fix still needs a yes: totals may not treat it as matched, and dependent figures are displayed as provisional alongside both spellings and the pending fix. That row's `join_status` is `proposed_normalization`.